**I plan to disable risk detection on our self-hosted Claude Managed Agents server now and unpause the auto-paused agents from the console tomorrow. Any problem with that order?**

Yes, reverse it. Once the feature is off on the server, the console can't resume paused agents. Any agent that risk detection paused and that you want running again has to be resumed beforehand, which an administrator does by clicking **Resume** on the agent's page.

Only then make the server change: set `serve: false` under `risk_detection` in the settings file, and apply it.

```yaml
risk_detection:
  serve: false
```

Because the next check can pause a resumed agent again, you can stop the checks with **More actions** and then **Turn off risk detection** in the console.